The `anthropic-workspace-id` header is a conditional requirement of the Claude API: it must be present when the API key is scoped to the whole organization. Its value is a workspace ID beginning with `wrkspc_`, shown below as a placeholder to replace with a real ID.

```bash
curl https://api.anthropic.com/v1/messages \
  -H "Content-Type: application/json" \
  -H "x-api-key: $ANTHROPIC_API_KEY" \
  -H "anthropic-version: 2026-10-21" \
  -H "anthropic-workspace-id: wrkspc_..." \
  -d '{"model":"claude-opus-5-6","max_tokens":16000,"messages":[{"role":"user","content":"Suggest a name for a bakery."}]}'
```

One category of call is excluded: Admin API requests refuse this header.